A game scripter named Tomas has confirmed that `claude.exe` sits in his user folder on Windows, yet PowerShell still can't run `claude`. His workaround has been typing the full file path each time. The likely reason is that the folder holding Claude Code isn't among the directories his shell searches, a list called PATH.

In Windows PowerShell, this command splits PATH into entries and keeps only the Claude Code install folder:

```powershell
$env:PATH -split ';' | Select-String '\.local\\bin'
```

If it prints something like `C:\Users\you\.local\bin`, the folder is already in PATH, and Tomas should move on to looking for conflicting Claude Code installations. An empty result means the folder is missing, and he needs to add `%USERPROFILE%\.local\bin` to his User PATH.